Starting Remote Control from a folder that has not been trusted yet used to end with Claude Code exiting. Release 2.1.284, dated September 28, 2026, replaced the exit with a question: the terminal asks whether to grant workspace trust for the folder. The command that received this improvement was `claude remote-control`.